Beta status in the Anthropic Java SDK's cloud integrations follows the specific offering, so the cloud provider alone does not answer the question. On AWS, the beta label applies to Claude Platform on AWS, whereas the Amazon Bedrock backends do not carry it. On Google Cloud, it applies to the Anthropic managed offering of Claude Models on Google Cloud, whereas the Google managed `VertexBackend` does not carry it. The two beta classes are therefore `AwsBackend` and `GoogleCloudBackend`.